**Q: I have npm's `claude.cmd` on my Windows `PATH`. Will the Python Agent SDK pick that up and hit the batch script refusal I've heard about?**

Probably not, since most Windows installs never reach that error. As long as you haven't set `cli_path` in `ClaudeAgentOptions`, the Python Claude Agent SDK chooses a Claude Code CLI in this order:

1. The bundled CLI. The Windows x64 wheel of `claude-agent-sdk` ships with a `claude.exe`.
2. Any native `claude.exe` that it can discover.
3. A batch shim such as `claude.cmd`, only as the fallback.

The `Refusing to execute batch script` error comes up when the SDK lands on that last step, or when `cli_path` names a `.bat` or `.cmd` file directly, because setting it skips discovery.